# The Life of a Stored File in the Claude Files API

A file's life in Anthropic's Files API begins with an upload to Anthropic's secure storage. The point of that step is economy of repetition: content that would otherwise travel with each Claude API request is sent once, assigned a unique `file_id`, and cited by that ID as often as needed.

The upload returns a file object that describes what was stored:

```json
{
  "id": "file_011CNha8iCJcU1wXNR6q4V8w",
  "type": "file",
  "filename": "document.pdf",
  "mime_type": "application/pdf",
  "size_bytes": 1024000,
  "created_at": "2025-01-01T00:00:00Z",
  "downloadable": false,
  "expires_at": null
}
```

The `id` is the value that later requests pass as `file_id`. The `downloadable` field is `false` here, as it is on every file you upload.

During its working life, a file may serve as input to the code execution tool, a use that suits the Files API particularly well. Datasets and documents go in, and results such as charts come out. Those results form a second class of file: anything created by skills or by the code execution tool can be downloaded, whereas your own uploads cannot.

Stored files can also be managed. Alongside uploading, downloading and referencing in Messages requests, the API provides list, retrieve and delete operations.

A file's life ends in one of two ways: it is explicitly deleted, or it reaches its configured expiration. Until one of those happens it is retained, and the Files API is accordingly not eligible for zero data retention (ZDR).